Someone looking for the granular OAuth scopes that cover an account's inbound blocked statistics in Zoom Phone will find them under names built on the word `extension`. The partner-built Zoom plugin in anthropics/knowledge-work-plugins pairs "List an account's inbound blocked statistics" with `phone:read:list_extension_inbound_block_rules_stat` and pairs "Delete an account's inbound blocked statistics" with `phone:delete:extension_inbound_block_rule_stat`. Either scope is completed by an `:admin` or a `:master` suffix.